Hana's Python support agent connects to several MCP servers, which supply external tools to Claude. For an offline test run she wants all of those tools blocked, and she has been pasting in every tool name by hand and updating the list whenever a server changes.

Deny rules in the Claude Agent SDK accept tool-name globs, which are wildcard patterns over tool names. One entry covers every MCP tool across all servers:

```python
disallowed_tools=["mcp__*"]
```

For a run in which every tool should be blocked, the single wildcard matches them all:

```python
disallowed_tools=["*"]
```

These broad patterns work only on the deny side. The same `"*"` or `"mcp__*"` placed in `allowed_tools` is ignored and approves nothing, because allow globs must name one configured server.